So that the Model Context Protocol (MCP) project speaks with one voice during an EU Cyber Resilience Act (CRA) escalation, a single person handles the outside contact. Reporters have to file a private advisory, and other maintainers leave the direct contact to the Core Maintainer or Lead Maintainer who was notified. That individual writes to steward@linuxfoundation.org and carries on all later work with the Linux Foundation CRA steward.